Before bumping a Claude dependency to, say, Go SDK 2.0.0 or PHP SDK 1.0.0, a reviewer had three items to check: the license, which became Apache 2.0 in place of MIT; the default API version, which became `2026-10-21`; and additional breaking changes that applied regardless of API version. The same three items held for every client SDK and for `ant` CLI 2.0.0 in the release of October 21, 2026.